Tracing an automatically raised spend limit back to its origin means finding the spend-limit increase request whose automatic approval set it. Such a request is identified by a tagged ID that looks like `slir_...`. The Anthropic Terraform provider, which is in public beta, reports that ID as `spend_limit_increase_request_id`, inside `items.auto_raise` of the `anthropic_beta_effective_spend_limits` data source.

```hcl
data "anthropic_beta_effective_spend_limits" "report" {}

output "limit_and_request" {
  value = [for row in data.anthropic_beta_effective_spend_limits.report.items : [row.spend_limit_id, row.auto_raise.spend_limit_increase_request_id] if row.auto_raise != null]
}
```